"Best Practices: Claude for Excel and Claude for PowerPoint" is an Anthropic webinar available on demand. It is meant for professionals who are ready to move beyond one-off prompts and make Claude a reliable part of how they work, from first draft to final deliverable. The session concentrates on the habits, setups and techniques that, in Anthropic's words, "turn Claude from a helpful tool into a true workflow accelerator." Its featured speakers are Dan Mason, Emily Gray, Nicholas Lin and Lina Moufarreh, all of Anthropic.